ic-memo, a skill in Anthropic's anthropics/financial-services repository on GitHub, is meant for three situations: preparing for investment committee (IC), writing up a deal, or creating a formal recommendation. Its description lists five trigger phrases. They are "write IC memo", "investment committee memo", "deal write-up", "prepare IC materials" and "recommendation memo". The skill sits in the valuation-reviewer agent plugin and concerns private equity deal approval.